A developer who asks for help with Claude on Google Cloud could be on either of two platforms, one operated by Anthropic and one operated by Google as Vertex AI. The parenthetical in the product name separates them: "(Anthropic managed)" or "(Google managed)". Drop that parenthetical and the remaining phrase, "Claude Models on Google Cloud", refers to both, so it cannot identify the platform alone.